After a merger, a ferry operator holds two AWS accounts running the same timetable bot on Claude Opus 5.5 through Amazon Bedrock. One account first called a Claude model on Bedrock in 2025, the other in October 2026. The bot edits old turns, which fails the prefix check: `system`, `tools`, and earlier messages must stay as they were when each thinking block was produced.

For Claude Fable 5.1, Opus 5.5, Sonnet 5.5, and Haiku 5.5 with `prefix_mismatch_behavior` unset, the cutoff is August 31, 2026. The 400 error applies to AWS accounts that first used any Claude model on Bedrock on or after that date. The same rule holds for Google Cloud projects on Claude Models on Google Cloud (Google managed).

The October account therefore gets the error. The 2025 account can get either the 400 error or no error, so the shared code should handle both.